Each term, a language school hands its `#spanish-tutors` Slack channel to a new coordinator who wants Claude back on default behavior. The tutors don't want to lose what Claude remembers, so the developer hesitates over deleting the channel's record and starting again.

A reset fits better than a removal. With the Claude Tag API (a beta for Claude Enterprise organizations only), clearing each of a channel's settings resets it while keeping its sessions and memory.

Two exceptions shape the request. A reply mode can't be cleared, so it stays out. And if the request returns `runner_pool_restricted`, it should be sent again without the environment setting.

Afterward the channel inherits whether Claude is on. Any Claude Tag Bundles attached to the channel itself remain until each one is detached separately.